**Q: I read a while back that MCP servers are little programs you run on your own laptop. Now a vendor is handing me an "MCP URL." Did I misunderstand something?**

Your picture was once accurate, but it's out of date. The Model Context Protocol (MCP) is an open standard, created by Anthropic, that AI applications use to connect to tools and data. MCP servers used to run only locally, for example on a user's laptop.

Developers can now build and host remote MCP servers, which communicate with AI apps over the internet and give models access to internet-hosted tools and data. The URL from your vendor points to that kind of server. In Claude, you connect to a remote MCP server by adding it as a custom connector.